**Measuring how soon the API response stream starts in Claude Code**

The delay between starting an API request and receiving the opening event of the response stream is recorded by Claude Code in milliseconds. That opening event precedes the first token, so the number shouldn't be read as the moment text began to arrive, even though the attribute's name abbreviates "time to first token". The attribute is `ttft_ms` on the `claude_code.api_request` OpenTelemetry event, and it requires Claude Code v2.1.268 or later.